On a new build machine, Dmitri runs Claude Code with `-p` against a fresh clone. The repository's reviewer agent is supposed to trigger a validation script automatically, as it does on his laptop, but the script never runs here.

The cause is workspace trust. The script is a hook defined in the YAML frontmatter of a project subagent, and Claude Code runs such hooks only after the workspace trust dialog has been accepted for the folder the agent file came from. A `-p` session doesn't count as accepting that dialog.

Dmitri needs to accept the trust dialog for that folder on the build machine before the subagent's hooks will fire. Project skills differ: their frontmatter hooks follow the settings-file trust rule and can run under `-p` in an untrusted folder.